**Was SEP-2149 only about who gets to approve decisions?**

Authority was just part of the motivation. SEP-2149, the Model Context Protocol proposal for group governance and a charter template (created 2025-01-15, Final), also listed three problems about people and boundaries. Participation confusion meant community members were unsure who should join groups, what levels of involvement existed and how to get more involved. Scope creep meant that groups without explicit boundaries could gradually expand into areas owned by other groups or outside their mandate. Finally, the distinction between Working Groups and Interest Groups wasn't always clear to participants, which produced mismatched expectations about outputs and commitment.